**I changed `subtle` in my Claude Code theme to make the hints and timestamps easier to read, and they look the same. Is it broken?**

No, `subtle` is the wrong token for that. In a Claude Code custom theme, hints, timestamps and disabled items count as secondary text, and their color comes from `inactive`. The `subtle` token covers faint borders, dividers and symbols. Put `inactive` in the `overrides` object of your theme file in `~/.claude/themes/`:

```json
{
  "base": "dark",
  "overrides": {
    "inactive": "#b0b0b0",
    "subtle": "#555555"
  }
}
```

Claude Code reloads the file when it changes, so a running session picks up the edit. Check spelling if nothing happens, because unknown tokens and invalid color values are ignored.